Under three cents, $0.026 USD at most, covered either new instructions or a new effort level when Anthropic delivered them in a message on the Messages API. Editing the system prompt instead reached $1.26 USD (about 25 to 50 times as much), and changing effort at the top level reached $1.02 USD (20 to 40 times). The setup was a cached conversation near 100,000 tokens containing a first reply and its thinking, on Claude Sonnet 5.5, Claude Opus 5.5, and Claude Fable 5.1. The cheap forms were mid-conversation system messages and per-message effort (beta).